Helix GenoSphere, a plugin in the Claude marketplace, has a clinical side in addition to its genomic queries. It lets users search standardized medical vocabularies, which cover conditions, drugs and labs. For any concept, users can obtain a privacy-protected patient count from the Helix GenoSphere™ dataset, whose participants have linked longitudinal electronic health record (EHR) data according to the listing.